**Q: We're flashing the same firmware onto several boards for Claude's Hardware Buddy feature. What should each one call itself so it shows up when we connect, and so we can tell them apart?**

Have each board advertise a name that starts with `Claude` over the Nordic UART Service, the serial-over-Bluetooth-LE service that the Hardware Buddy BLE Protocol uses. That prefix lets the device picker in the Claude desktop app filter its scan list to your hardware. To tell several boards apart, append a few bytes of each board's Bluetooth MAC address to the advertised name. The entries then stay distinguishable in the picker when you click **Connect** in the Hardware Buddy window.